**What XML tags do in a Claude prompt**

XML tags serve as delimiters in a prompt written for Claude. A delimiter is a marker that shows where one piece of content begins and where it ends; in this case the markers are an opening tag like `<docs>` and a matching closing tag like `</docs>`. With these markers in place, Claude can better understand how the prompt is organized and what its author intends. The result is responses that are more consistent and more accurate.